A dependency-upgrade bot runs on Claude Managed Agents in a cloud environment with `limited` networking. Its developer turned on the switch for package managers and expected the bot to be able to read the package registry's web pages too. Its attempts to open those pages fail with `url_not_allowed`.

The two settings `allow_package_managers` and `allow_mcp_servers` add no hosts for the `web_search` and `web_fetch` tools. Under `limited` networking, since October 7, 2026, these tools reach only hosts matched by the environment's `allowed_hosts` list.

The fix is to add the registry's host to `allowed_hosts`. That change has a second effect to weigh: listing a host there also opens it to the sandbox, so it becomes reachable by more than the web tools. The same applies to the host of an MCP server that the bot wants to fetch pages from.